**Claude Code in supported IDEs on Pro, Max, and Ultra plans**

Claude Code in an IDE is covered by individual Pro, Max, and Ultra plans. Supported IDEs include VS Code, Cursor and other VS Code forks, and JetBrains IDEs such as IntelliJ and PyCharm. Sign-in uses the same Claude credentials that the person uses for Claude Code in the terminal. Work done through the IDE counts toward the usage limits shared across Claude and Claude Code.